**Async tools and the last-three-messages pattern**

Async tools let a tool call keep running while the conversation continues, which affects threshold compaction (Claude API, beta). Before replacing history with the `compaction` summary block plus the last three messages, run two checks at each compaction:

- Was a call still running at the block? It was if its latest `tool_result` before the block has `status: "running"`.
- Does one of the three kept messages contain a `tool_result` for a call made before them?

If either answer is yes, keep the original message list, append the response and continue the request.